An agency recruiter is wrapping up one client's search and starting another. In Gem she has old work to put away, new work to save, and enrollments to change, and she would like to handle it while she is already in Claude.

The Gem plugin in the Claude marketplace offers the Gem MCP, which connects Gem recruiting data with Claude through a list of named tools. Four of them work on what Gem calls a project: `get_project`, `save_project`, `archive_project` and `edit_project_enrollment`. The names line up with her chores. One gets a project, one saves a project, one archives a project, and one edits a project's enrollment.

She connects Gem from claude.com/marketplace/plugins/gem by choosing "Add to Claude." These four project tools are part of the 24 tools that the Gem listing shows.